# Worked example: porting a vault credential lookup from AWS to Google Cloud

A developer has a curl command that retrieves a credential stored in a vault on Claude Platform on AWS, using the Claude API's beta Retrieve a Credential endpoint. She needs the equivalent for Google Cloud (Anthropic managed). The AWS command ends with these four lines:

```bash
    --aws-sigv4 "aws:amz:$AWS_REGION:aws-external-anthropic" \
    --user "$AWS_ACCESS_KEY_ID:$AWS_SECRET_ACCESS_KEY" \
    -H "x-amz-security-token: $AWS_SESSION_TOKEN" \
    -H "anthropic-workspace-id: $ANTHROPIC_AWS_WORKSPACE_ID"
```

**Replacing the signature.** The first three lines perform SigV4 authentication with an AWS access key, secret key and session token. On Google Cloud a single header takes their place: a bearer token printed by `gcloud auth application-default print-access-token`.

**Moving the workspace.** The fourth line sends `anthropic-workspace-id`, a string header and one of the three optional headers that the endpoint accepts. The other two are `anthropic-version`, also a string, and `anthropic-beta`, an array of AnthropicBeta values. Anthropic's Google Cloud example leaves the workspace header out. Its URL holds the workspace ID after `/workspaces/` and the project after `/projects/`, with `/locations/global/` between them.

**Keeping the rest.** The `anthropic-version: 2026-10-21` and `anthropic-beta: managed-agents-2026-04-01` headers carry over unchanged.

The finished Google Cloud command is:

```bash
curl https://claude.googleapis.com/v1/projects/$ANTHROPIC_GOOGLE_CLOUD_PROJECT/locations/global/workspaces/$ANTHROPIC_GOOGLE_CLOUD_WORKSPACE_ID/invoke/v1/vaults/$VAULT_ID/credentials/$CREDENTIAL_ID \
    -H 'anthropic-version: 2026-10-21' \
    -H 'anthropic-beta: managed-agents-2026-04-01' \
    -H "Authorization: Bearer $(gcloud auth application-default print-access-token)"
```

Everything after `/invoke` is the endpoint's ordinary path, `/v1/vaults/$VAULT_ID/credentials/$CREDENTIAL_ID`.